An event-planning assistant on Claude Fable 5.1 rewrites earlier turns when a guest list changes, and some of those requests fail with a 400 while others succeed. The on-call developer wants behavior that can be predicted.

The inconsistency comes from the preserved-thinking check, which requires each replayed `thinking` block to match the conversation that produced it. On Claude Fable 5.1 with `prefix_mismatch_behavior` unset, a failing request might or might not be rejected. Anthropic's guidance gives these routes:

1. Go append-only: change nothing already sent, and add the new guest list in a new turn.
2. Set `prefix_mismatch_behavior`. A request that sets this field opts in to enforcement of the check.
3. Otherwise, write code for both cases, a 400 and no error.

Opting to drop mismatched thinking is not a fix. Claude re-creates the reasoning it can no longer read, which can increase output tokens.